**Designing a conversation object for our chat backend. We send the `thread` field to the Claude Messages API ourselves. Which variables does it need per conversation?**

Four. A message thread (beta) is short-lived server-side storage that can fail to continue, so your Python code tracks enough to recover:

```python
history: list[BetaMessageParam] = []
previous_id: str | None = None
replayed = False
threaded = True
```

`history` is your own copy of the entire conversation, which you resend when the thread is lost. `previous_id` is the last response's `id`, used as `previous_message_id` on the next continue request. `replayed` records whether the last reply came from a replay, meaning a full resend in a new thread. `threaded` turns `False` once this conversation can't use a thread. `BetaMessageParam` is imported from `anthropic.types.beta`.